**What a retrieved Claude dream looks like**

Fetching a dream, the Claude API's asynchronous memory-store reorganization job, yields JSON with `"type": "dream"`, an `id` and a `status` such as `"pending"`. The sample response has three timestamps: `created_at`, `ended_at` and `archived_at`. It also shows `inputs`, `outputs`, `instructions`, `output_behavior`, `session_id` and `usage`, plus a `model` object holding `id` and `speed` and an `error` object holding `message` and `type`. This structure is the `BetaDream` object returned by Get a Dream, and it remains volatile while the Dreams API is in research preview.